Priyanka is a graduate student whose home folder on the lab's compute server lives on shared network storage. One morning her requests in Claude Code start failing with `API Error: 401`, although she hasn't changed anything about her account.

Her first check should be disk space. Claude Code's configuration directory (`~/.claude`, or the directory named in `CLAUDE_CONFIG_DIR`) sits on that network filesystem, and Claude Code stores her login there in a plaintext file, `.credentials.json`. If the filesystem is full, or her personal quota on it is used up, Claude Code has nowhere to write a new or renewed login. Priyanka looks at both the overall free space and her own quota. If either is exhausted, she frees space and then signs in again with `/login`.